**Change request: splitting a trivia game off a shared App Attest integration**

*Situation.* Three of our iOS apps call the Claude API with App Attest through the Claude for Foundation Models Swift package (beta, OS 27 betas required). All three bundle IDs sit in one app integration, the Claude Console registration that holds our Apple Developer Team ID and between 1 and 32 bundle IDs. The trivia game is being retired, and the other two apps stay live.

*Constraint.* Revocation acts on the whole integration, covering every bundle ID in it, and it is permanent. It revokes outstanding tokens and bars devices from requesting more. Revoking today would stop all three apps, and only a new integration plus app updates would restore the two we keep.

*Plan.* Move the surviving apps first, following the setup order. The person doing it needs the Team ID and the admin role in our Console organization.

1. In Xcode, confirm that both targets have the **App Attest** capability under **Signing & Capabilities**.
2. Create an integration for the two apps at `platform.claude.com/keys/app-integrations`.
3. Copy the client ID from its **Overview** tab.
4. Pass it to `.appAttest(clientID:)` in both apps and release the updates.

*Cutover.* Installations still using the old client ID lose access at this point.

5. Return to the App integrations page. It lists integrations from every workspace in the organization, so use the **Workspace** filter and check the **Workspace** column to be sure of the row.
6. Open the three-dot **More actions** menu at the end of the old integration's row, select **Revoke**, and confirm.